Claude-powered artifacts, AI-powered apps built in the Claude app, had three limitations that Anthropic described as current in its July 25, 2025 article. The first was "No external API calls (yet)." The second was no persistent storage. The third was that the capability was limited to a text-based completion API. These limits reflect the state of the feature as that article described it.